**What actually comes in the Kowalah plugin on the Claude marketplace?**

The Kowalah plugin combines a connector with skills. The connector, also named Kowalah, connects to `mcp.kowalah.com`. The skills shown on its listing include these six:

- `buyer-enablement-tools`
- `campaign-planning`
- `churn-reduction`
- `content-production`
- `customer-advocacy`
- `customer-interviews`

Each skill's description opens with a question or problem that a marketing team leader might raise, such as which customers are at risk or how to plan a campaign that moves pipeline, and then says what the skill helps the team do about it.